An org-wide automation at a courier-dispatch software firm rewrites bucket policies and IAM roles to a house standard every night. The platform lead asks whether the bucket created for Claude data can join the rollout.

It should be excluded. Once an Enterprise Frontier Safeguards (EFS) Amazon S3 stack on Claude Platform is deployed, the bucket configuration, bucket policy, key policy, roles and role policies must not be edited. The sole exception is setting `ReviewExpiryDays`, the number of days review files are kept. Lifecycle rules stay as written: a bucket that lacks a required rule, or gains an expiry rule, fails "Test setup" or a later check.

An update means rerunning the original `aws cloudformation deploy` command with its overrides:

```
--parameter-overrides OrganizationId=... BucketName=... RoleDigest=... ReviewExpiryDays=<days>
```

Any parameter left out keeps its old value, even if the template file has a different one.